Instruction scope on Claude Opus 4.8 has to be written into the prompt when a rule should apply broadly. The model does not silently generalize an instruction from one item to another, so guidance given about a single item stays with that item. State the reach of the rule in plain words, as in this example:

```text
Apply this formatting to every section, not just the first one
```